**Q: I'm new to Anthropic's lesson-planning skill for teachers. When it's finally time to produce the materials, what is Claude supposed to look at before writing anything?**

In Step 5a of the `k12-lesson-plan-creation` skill, the first instruction is to read `references/output.md` in full. That file holds the hard requirements for the content of every document the skill makes. The skill lists five of them: brevity, everything matches, reading level and workload, sentence supports, and integrity. Only after that reading does Claude move on to `references/lesson-json.md` and write the lesson's `lesson.json` file. Both paths are relative to the folder that holds the skill's SKILL.md.